Kenji is setting up a cloud environment for a Claude Managed Agents project and has to decide how freely its container may reach the network. In the Anthropic Terraform provider, which is in public beta, that decision lives in `config.cloud.networking` on the `anthropic_beta_environment` resource. This attribute is the network configuration policy, and it has two optional policy types.

The `limited` type takes `allowed_hosts`, `allow_mcp_servers` and `allow_package_managers`. The `unrestricted` type has no nested attributes.

```terraform
networking = {
  limited = {
    allowed_hosts = ["api.example.com"]
  }
}
```

Kenji should also know how updates behave. Omitting `networking` on update preserves the existing value, so deleting the block from his file later leaves the policy as it was.